**Q: Inter and Roboto are the safe, professional fonts, right? I was going to tell Claude to stick with those for a polished frontend.**

If you want a distinctive result, those are fonts to exclude. The typography-only prompt in the Claude Cookbook guide "Prompting for frontend aesthetics" (October 21, 2025) starts from the idea that typography instantly signals quality, and it treats these fonts as boring and generic. A typography-only prompt is system-prompt guidance about fonts alone, and this one opens like this:

```text
Typography instantly signals quality. Avoid using boring, generic fonts.
**Never use:** Inter, Roboto, Open Sans, Lato, default system fonts
```

The excluded set is therefore Inter, Roboto, Open Sans, Lato and default system fonts. The same prompt offers replacements, such as Fraunces for editorial pages or Satoshi for a startup look. The guide's Python notebook sends it to `claude-sonnet-5-5`.